Leila runs weekly planning for a small group maintaining a Model Context Protocol (MCP) SDK. On her list are a well-argued proposal for a new helper that several teams would benefit from and a bug that is annoying but limited in impact. She assumed priority rankings were only for bugs and has been leaving the proposal unranked.

The MCP SDK tier rules give both items the same priority label. `P2` covers moderate issues and valuable feature requests. It sits below `P1`, which is for significant bugs affecting many users, and above `P3`, which is for nice-to-haves and rare edge cases. Priority labels belong only on actionable issues, so Leila checks that each item is actionable and then applies `P2` to the proposal and to the moderate bug.